**`--userns-remap` and `--ipc private`**

These two Docker options add hardening to a container that runs Claude Code or an Agent SDK application. `--userns-remap` maps the container's root user to an unprivileged user on the host; it requires daemon configuration, and it limits the damage from a container escape. `--ipc private` isolates inter-process communication, which prevents cross-container attacks. Both go beyond the base hardened setup of dropped capabilities, a read-only root filesystem, and no external network.